An IT administrator reviewing a proposal hears that Claude will "drive a browser" for the support team. He pictures an AI model holding a remote session on a machine and asks the developer what actually moves the mouse.

The feature is Claude's computer use, and in it Claude does not directly control a computer. When Claude decides to interact with the screen, it sends a tool use request, just as it would for any other tool. The developer's server receives that request and executes the matching action, such as clicking a button, typing text or taking a screenshot. The team's own infrastructure is what translates Claude's requests into actual computer interactions.

In Anthropic's reference implementation, those actions run in a containerized environment, namely a Docker container running Firefox with code that simulates keypresses and mouse movements.